**Creating Taktile Agents and managing their versions**

A machine learning engineer at a bank wants to copy an existing agent setup, change the copy, and check which agent versions rely on a flow she is about to touch. She asks whether the Taktile connector for Claude has tools for this.

It does. Taktile Agents are agents that can be part of Taktile's automated decision logic, and the connector lists tools for the agents themselves and for their versions.

For agents:

```
agents__create_agent
agents__update_agent
agents__list_agents
```

For versions:

```
agents__create_agent_version
agents__duplicate_agent_version
agents__get_agent_version
agents__update_agent_version
agents__list_agent_versions
agents__list_agent_versions_depending_on_flow
```

Going by the names, her copy matches `agents__duplicate_agent_version`, her change matches `agents__update_agent_version`, and her dependency question matches `agents__list_agent_versions_depending_on_flow`. All nine tools carry the `agents__` prefix, which marks the connector's tools for Taktile Agents.